# Tutorial: giving a triage agent its own folder, vault included

`ant apply` (Anthropic's `ant` CLI, 2.18.0 or later) lets you keep everything for one Claude Managed Agents agent together:

```
agents/triage/agent.md
agents/triage/environment.yaml
agents/triage/vault.yaml
agents/triage/deployment-nightly.yaml
```

**Step 1: name the files.** Filename matching works when the resource kind leads the name, so `agent.md`, `environment.yaml` and `deployment-nightly.yaml` are recognized. A name like `staging-environment.yaml` would not be, while `environment_staging.yaml` would. A file named for its kind alone, such as `agent.md`, takes the directory's name, here `triage`.

**Step 2: declare the vault.** A vault is a container for credentials, and a filename never makes one. Outside `vaults/`, the file has to state its type:

```yaml
# agents/triage/vault.yaml
type: vault
display_name: triage-vault
```

**Step 3: apply the vault first.** Deployments normally point at other resources by relative path, but `vault_ids` accepts only `vlt_...` IDs. Apply the vault from the repo root, then read its ID from `claude-lock.json`, the file where `ant apply` records IDs under each path as the plan prints it:

```sh
ant apply agents/triage/vault.yaml
jq -r '.resources["./agents/triage/vault.yaml"].id' claude-lock.json
```

Copy the result into the `vault_ids` field of `deployment-nightly.yaml` and apply that file.

**Step 4: add credentials separately.** The vault file only creates and renames the container. Put credentials in with `ant beta:vaults:credentials create` or an SDK. `ant apply` never reads or diffs them, so they don't appear in any plan.

**Step 5: know the cost of cleanup.** If the vault is later removed with `--prune`, it gets archived, and archiving purges the secrets it held.